**Q: One of our GA4 event counts shifted last week and nobody knows why. Is there a Claude skill for digging into that without touching our settings?**

The `ga4-events-and-key-events` skill fits this case. It comes with the Google Analytics Skills – Automations.app plugin in the Claude marketplace, and diagnosing count changes is one of its two stated uses. The skill audits Google Analytics 4 (GA4) event counts, event taxonomy, parameter availability and trends in key events. Its other use is drafting measurement specifications. Whether it is diagnosing a count or drafting a specification, the skill is meant to work without changing settings.